Connectors and plugins on the Claude for Government Config page add up as they pass down the levels. If a tenant contributes some entries and an organization contributes others, the organization's entries join the tenant's and do not replace them. Not every list behaves like this, since network hosts are overwritten by the most specific level. The setting kind that gathers entries from every level of the chain is named a collection.